**There's a Claude API beta feature I'd love to use in our HIPAA workload. Is it included in the BAA automatically?**

Assume it isn't until you confirm otherwise. Beta features generally sit outside the HIPAA Business Associate Agreement (BAA), with the exception of those explicitly marked eligible in the feature eligibility table on Anthropic's API and data retention page. Look the feature up there and check your signed BAA, which is the official authority on coverage, before you send protected health information through it. A successful request doesn't prove coverage.

Separately from betas, flagged content and legal holds are also outside what HIPAA readiness covers.